Zapier for Home Services, a plugin in the Claude marketplace, names six trades as its intended users: plumbing, HVAC, roofing, electrical, cleaning and landscaping companies. According to its listing, the plugin's tasks can be run in two ways. A user can do a task a single time from a chat, or keep it running as an automation. Appointment reminders show both modes, since they can be sent once or every evening.